MSApps Mac Agent Hygiene, a Claude marketplace plugin that keeps a Mac running Claude Code agents from filling its disk, includes three components. The first is Mac Agent Hygiene, which runs on the user's computer. The second is a skill named `mac-agent-hygiene`. The third is the `/hygiene-status` command, which gives a disk hygiene snapshot for the Mac.